# Architecture decision record: separate keys for publishing and auditing plugins

**Status:** Accepted.

**Context.** Our Claude Enterprise organization uses the Plugins API from two systems. A release pipeline publishes plugins (packages that extend Claude for members), and the security team's audit tool reviews them. Both have shared one Enterprise Admin API key.

**Decision.** Each system receives its own key.

*Pipeline key: `write:plugins` and `read:plugins`.* The write scope unlocks these actions:

- creating a plugin
- creating a version
- changing the version that members are served
- deleting a plugin
- setting and removing installation settings, which control who can use a plugin
- setting a marketplace's default

It also allows marketplace validation. Reading is absent from that list. The pipeline fetches each plugin after upload, so the read scope is added to the same key, which may hold more than one scope.

*Audit key: `read:org_audit`.* This read-only scope is designed for security-audit integrations. It covers each Plugins API `GET` endpoint, archive downloads included, and the read endpoints of User management and the Compliance API. The tool cannot alter anything with it, and it cannot validate a marketplace.

**Consequences.** The split removes write access from the audit tool, but it leaves both keys able to see members' files. Any key with `read:plugins`, `read:org_audit` or `read:compliance_org_data` can download the files of plugins in members' personal marketplaces through `GET /v1/organizations/plugins/{plugin_id}/versions/{version}/content`. Some of those files are not visible in claude.ai's admin settings. The Compliance API Activity Feed may record such a download, and a record is not guaranteed, so an empty feed does not prove that nothing was fetched.

**Rejected option.** A pipeline key with only `write:plugins` has no download access, but the post-upload lookup would have to be dropped.